The Inference hooks circuit breaker is shared: prompt frames, tool call frames and file frames all feed a single breaker, which stops enforcement after sustained failures from your AI security server. A failure on any of the three frame kinds adds to it. As a result, failing file frames can shut down every check, prompt and tool call checks included. The test prompt sent by **Test connection** is not counted. Inference hooks are limited to Claude Enterprise organizations.